Loan terms, servicing and watchlist status, collateral exposure and bond-level detail can all be examined by an AI connected to Trepp's commercial real estate and structured finance data, as can financials, occupancy and leases. Trepp describes this as the ability to "drill into" those subjects. It is a function of the data layer in TreppMCP, Trepp's connector on the Claude marketplace.